A securities lawyer notices that the same newly adopted rule appears twice in her morning digest and wants to know why. The Regulatory Source Catalog for the reg-feed-watcher skill, part of the regulatory-legal plugin in Anthropic's claude-for-legal repository, explains it: SEC rules-adopted news typically also posts to the Federal Register, so those items should be deduplicated when both sources are watched. The SEC press release feed is open RSS with no authentication:

```
https://www.sec.gov/news/pressreleases.rss
```

It covers rules, enforcement and speeches, in press release form only. The SEC's RSS hub is sec.gov/about/rss-feeds. If she also wants company filings, EDGAR structured-filing feeds are at sec.gov/structureddata/rss-feeds and update every 10 minutes during business hours. The catalog's URLs were verified as of May 2026.